The first version of a hotel booking agent executes every tool request that arrives from its Claude Managed Agents session. Its developer now needs a way to tell which cancellations may go ahead, which need a manager, and which were refused.

That decision travels on the event itself. Custom tools are the tools that your application runs, and the client must check `evaluated_permission` on each `agent.custom_tool_use` event before acting:

- If it is `allow`, run the tool and send a `user.custom_tool_result`.
- If it is `ask`, send a `user.tool_confirmation`, and run the tool only after approving the call. The result follows as a `user.custom_tool_result`.
- If the call is denied, do not run it.

A denied call also gets no result. The booking client should not send a `user.custom_tool_result` to report that it skipped a refused cancellation.